**Allow public client flows**, found under **Authentication** in the Microsoft Entra app for the Claude for Government Microsoft 365 connector, must be set to **Yes** and saved. Claude Desktop signs in as a public client, meaning it has no client secret. Leaving the setting off makes brokered sign-in (through the operating system's account broker) fail on managed devices with Entra error `AADSTS7000218`. Turning it on also permits the device-code sign-in flow, which attackers can misuse for phishing.